Removal or alteration of an Access Transparency event after commitment is detectable by cryptography. A Claude Platform organization fetches signed checkpoints and Merkle proofs through the Compliance API and checks them itself. The feature that supplies them is the organization's transparency log. Two cautions apply before building on it. During the beta, endpoints and the shapes of responses may change. Anthropic also offers the log as information only: it was neither designed nor certified to meet security, privacy or regulatory requirements, and judging its fit with your obligations is up to you.